A game studio is adding two Claude features: short replies from shopkeeper characters, and an agent that refactors the engine code for hours at a time. The lead engineer planned to use one model for both until the first cost estimate arrived.

Choosing a Claude model means weighing capabilities, speed, and cost. Base prices below are input / output per million tokens, and latency is relative to the current lineup.

| Model | Price | Latency |
| :-- | :-- | :-- |
| Claude Fable 5.2 | $8 / $40 | Moderate |
| Claude Opus 5.6 | $4 / $20 | Moderate |
| Claude Sonnet 5.6 | $2 / $10 | Fast |
| Claude Haiku 5.5 | From $0.10 / $0.50 | Fastest |

Claude Opus 5.6 is built for long-running agentic coding, including large-scale refactoring, so it suits the engine agent. For shopkeeper lines, the faster and cheaper models are worth testing. Anthropic's guidance on the trade-off is at https://platform.claude.com/docs/en/about-claude/models/choosing-a-model.